Sixty seconds and one hour are the two time limits that apply to a managed-agent session's Sandbox in the claude-quickstarts Modal demo. The one-hour figure is a hard timeout on the Modal Sandbox itself. The 60-second figure is how long the runner inside the Sandbox waits after `session.status_idle` arrives with `stop_reason: end_turn` before exiting, and the clock resets whenever any other event comes in. That idle behaviour is the SDK default, which Anthropic's Modal self-hosted sandbox demo (`managed-agents/self-hosted-sandboxes/modal`) uses.